Devon, a high school teacher on a Pro plan, is following a friend's written steps for organizing lesson work in Claude. The steps say to pick between two options in the message box, but Devon's message box offers no such choice.

Devon has the new Claude experience, which combines chat and Claude Cowork. The sign is simple: if the message box no longer shows "Chat" and "Cowork" options, the user is on the new experience, and some steps written for the earlier layout may look different.

The new experience is available on Pro, Max, and Ultra plans. On Team and Enterprise plans, it is available where Chat and Cowork unified is turned on. A friend on a Team plan without that turned on wouldn't have the combined experience, which could explain why the two screens differ.